**A higher number that changes nothing**

Before a product launch, Tom tried to give his customer-facing workspace more throughput. He entered a value well above his company's overall limit, the request succeeded, and hours later traffic was still held at the old ceiling.

This is how Set Workspace Rate Limits works in the Claude API's beta organization API (`POST /v1/organizations/workspaces/{workspace_id}/rate_limits/{rate_limit_id}`). A workspace value above the organization's own limit is stored, but the organization limit still applies, so the lower of the two is enforced. If the organization allows 100,000 input tokens per minute and Tom sets 500,000 of the same type, the workspace is held to 100,000. A workspace override can hold a workspace below the organization limit but cannot lift it past that limit. The response's `limits` entries show `org_limit` next to `value`, so Tom can compare them.